Seven items are excluded from the HIPAA coverage that Anthropic offers for locally run tools on HIPAA-ready Claude Enterprise plans: skills, plugins, MCP servers, connectors, beta features, IDE extensions, and cloud sessions. What the business associate agreement (BAA) does reach under this arrangement, provided Anthropic's stated conditions are met, is the local mode of Claude Cowork and the local mode of Claude Code.